**How do I get a ranked view of what users are reporting and asking for out of the AppFollow AI Toolkit plugin, and can I limit it to part of a collection?**

Use the feedback-analysis skill, which analyzes feedback for an app or a collection over a time window. It produces KPIs with deltas against the previous window, trends in rating, volume and sentiment, callouts for anomalies, and ranked top bugs and feature requests. Limiting the scope is supported: the /feedback-analysis command in this Claude plugin builds the AppFollow feedback report for one app, a whole collection, or a chosen subset of a collection's apps over the window.